**Q: I'm fairly new to Docker. Where do the Zoom SDK files and my bot end up inside the image, and what runs first when the container starts?**

In the Dockerfile from the Zoom plugin's Linux transcription bot guide (anthropics/knowledge-work-plugins), the SDK directory `zoom_meeting_sdk/` is copied to `/app/lib/`. The `transcription_bot` binary and the audio setup script `setup-pulseaudio.sh` both go to `/app/`, and `chmod +x` makes the script executable. The `CMD` line puts the script first and the bot second.

```dockerfile
COPY zoom_meeting_sdk/ /app/lib/
COPY transcription_bot /app/
COPY setup-pulseaudio.sh /app/
RUN chmod +x /app/setup-pulseaudio.sh

CMD ["/app/setup-pulseaudio.sh && /app/transcription_bot"]
```

The script's job is to set up PulseAudio's virtual devices ahead of the bot.